**Since we switched to async tools, I sometimes spot a short tag in Claude's replies that seems to point at a running call. I figured it's the tool call ID and a private marker, so could I use it to check that a result is authentic?**

No, on each point. When your application answers a slow custom tool call with `status: "running"` and sends the output later, the Claude API adds text to those results that gives each async call a short reference. Claude alone uses it. It is different from the call's `id`, and your application neither sends it nor parses it. It also isn't private: it can show up in Claude's responses or thinking, so anyone reading those, your users included, can see it. Seeing the reference on a result is no proof that the result is real.